Legacy workspace keys for the Claude API can be created by a Workspace Developer, Workspace Limited Developer, or Workspace Admin in the workspace concerned. Organization admins are included, as they have the Workspace Admin role in every workspace. The default workspace is a special case: it has no member list, so organization developers and admins can create both personal keys and workspace keys there.